One reporting interface, the Usage and Cost Analytics API, supplies token usage and cost for both kinds of Claude organization. It serves a Claude Console organization, which is for building with the Claude API, and it serves a Claude Enterprise organization, which is for using Claude apps such as claude.ai. The organization type does not change which API a program picks for these figures. As with other administration from code, the program needs a credential before making calls.